**Does `JsonValue` come from a third-party JSON library?**

*A teammate's Claude integration uses `JsonValue` and `JsonField`, and the imports got stripped when he pasted it to me. I figured these belong to some outside JSON dependency I have to add.*

They belong to the Claude API Java SDK itself. Its `com.anthropic.core` package provides `JsonValue` and `JsonField`, along with a third class, `JsonSchemaLocalValidation`. If your editor proposes a same-named class from another library, skip it and pick the entry that starts with `com.anthropic.core`. Restore the imports that the pasted code needs from this list:

```java
import com.anthropic.core.JsonField;
import com.anthropic.core.JsonSchemaLocalValidation;
import com.anthropic.core.JsonValue;
```